`anthropic.FileDownloadParams{}` is the last of the three arguments to `client.Files.Download` in the Anthropic Go SDK, and it can be left empty. Ahead of it come a context and the file id as a string, such as a `FileID` taken from a code execution result. The call returns two values, an `*http.Response` and an error, and the file's content is read from the response's `Body`.

```go
file, err := client.Files.Download(ctx, id, anthropic.FileDownloadParams{})
if err != nil {
    log.Fatal(err)
}
// the bytes are in file.Body; close it after reading
```